Faster shipping with AI widens the distance between what teams have deployed and what they understand about it, Anthropic's customer Q&A with Pendo argues. The Q&A says Pendo's team is able to concentrate on "turning real user behavior into better products" because infrastructure, reasoning and tool routing are left to Claude. Pendo's product for closing that gap automatically, by finding and fixing usability issues in customer applications, is called Novus.